A script that needs to feed path or query parameters to Anthropic's command-line tool through standard input (stdin) relies on a feature dated 2026-05-04. On that day, the anthropics/anthropic-cli project gained the ability to accept both parameter types over stdin. The release that carried the change was `ant` CLI 1.5.0.